While adding cheaper refusal retries to a recipe-planning assistant, a developer puts the beta flag only on the second call, reasoning that the discount happens there. That setup is incomplete.

Fallback credit is the Claude API feature in which a refusal returns a token that lowers the cost of retrying on another model. It is in beta, and `fallback-credit-2026-07-01` belongs on the first request as well as on the retry. A single helper used for both calls keeps them consistent. With the Python SDK, pass `betas` to `client.beta.messages.create`:

```python
def send(model, messages, token=None):
    return client.beta.messages.create(
        model=model,
        max_tokens=1024,
        cache_control={"type": "ephemeral"},
        messages=messages,
        fallback_credit_token=token or anthropic.omit,
        betas=["fallback-credit-2026-07-01"],
    )
```

The original call leaves the token out, the retry supplies it, and both carry the header.